**Blocked requests in Claude Code artifacts**

The Content Security Policy (CSP) on a Claude Code artifact, the interactive page Claude Code publishes to claude.ai, blocks scripts from any host other than the six allowed CDNs: cdnjs, Tailwind, jQuery, unpkg, Plotly, and selected jsDelivr paths. An image loaded from your own server fails, and so does a `fetch`, XHR, or WebSocket call to your own API. Connector calls take a different route. They go through claude.ai, which makes the network call itself.